A bookbinder named Tomas built a paper-toned color mod called `paper` for the Code tab of the Claude Desktop app. He wants his own messages to match it: tan when the app is light, brown when it's dark.

A Claude Code mod is a plugin whose code lives in a file such as `register.js`, and his builds its theme with `makeColors`. He adds two lines between that `makeColors` call and the `register` function:

```javascript
Object.assign(theme.inputs.light, { 'bg-user-message': '#d9c4a0', 'text-user-message': '#2a241d' })
Object.assign(theme.inputs.dark, { 'bg-user-message': '#4a3a2b', 'text-user-message': '#f0e7d7' })
```

To check the result, he puts `paper` under `~/.claude/skills/` and moves other theme mods, such as `bubbles`, out of that directory. Then he starts a new local session and sends a message. His bubble is tan in light mode and brown in dark mode. If the mod also passed a `style` with `color` or `backgroundColor` on `UserMessage`, those would take precedence and need removing first.